Should the toggle for long-lasting customer access be on or off? The developer of a landscaping-quote writer can't tell from the size of his customer list or from how often quotes are generated.

Neither matters. For an app that uses Linked billing (beta on Claude Platform), where each landscaper pays for Claude usage through its own Claude organization, the **Offline access** setting follows from how the back end bills. It controls whether the app can get refresh tokens, which fetch new access tokens without asking the customer again.

* If his server bills only with the credential of the operator service account, the non-human account chosen to bill the app's customers, he leaves **Offline access** off.
* If it bills with customers' own access tokens, he turns it on. This includes the case where he simply wants every billed request to use the customer's own access token.